# Code review: a screenshot tool that attaches an image to its error

**Context.** This change adds a tool with the beta `betaZodTool` helper of the Anthropic TypeScript SDK, to be run by `client.beta.messages.toolRunner()`. The functions `isValidUrl` and `takeScreenshot` belong to the application, and `takeScreenshot` supplies a base64 PNG even when the page loads with an error.

**Submitted `run` function**

```typescript
run: async (input) => {
  if (!isValidUrl(input.url)) {
    throw new Error(`Invalid URL: ${input.url}`);
  }
  const result = await takeScreenshot(input.url);
  const image = [
    {
      type: "image",
      source: { type: "base64", data: result.screenshot, media_type: "image/png" }
    }
  ];
  if (result.error) {
    throw new ToolError(image); // wrong: an image inside an error result
  }
  return image;
}
```

**Must fix: the image in `ToolError`.** Give `ToolError` a string or text blocks and nothing else. An error result that holds an image is rejected by the Claude API. Since the goal is to let the model see the broken page, hand the image back as the return value of `run` and don't throw.

**Suggestion: the URL check.** With a plain `Error`, the message gets converted to a text content block. The class that the SDK provides for reporting a tool error to the model is `ToolError`, so use it here.

**Revised version**

```typescript
import { betaZodTool } from "@anthropic-ai/sdk/helpers/beta/zod";
import { ToolError } from "@anthropic-ai/sdk/resources/beta/messages";
import { z } from "zod";

const screenshotTool = betaZodTool({
  name: "take_screenshot",
  inputSchema: z.object({ url: z.string() }),
  description: "Take a screenshot of a webpage",
  run: async (input) => {
    if (!isValidUrl(input.url)) {
      throw new ToolError(`Invalid URL: ${input.url}`);
    }
    const result = await takeScreenshot(input.url);
    return [
      {
        type: "image",
        source: { type: "base64", data: result.screenshot, media_type: "image/png" }
      }
    ];
  }
});
```

Now a bad URL produces a text error, and a failed page reaches the model as a returned image.